**A podcast-summary spreadsheet with only two prices in it**

Monthly cost estimates for a podcast-summarizing service live in a spreadsheet with two cells: Claude Fable 5 input at $10 per million tokens (MTok) and output at $50. The developer now wants to model bulk jobs and repeated prompts, and to compare other Claude models.

The Claude Platform Pricing page, https://platform.claude.com/docs/en/about-claude/pricing, carries the full price list, with batch discounts and prompt caching rates included. For Claude Fable 5, the Batch API takes 50% off input and output, a 5m cache write costs $12.50 / MTok, a 1h cache write costs $20 / MTok, and a cache read costs $1 / MTok.

The cache read price differs by model. It is 10% of base input on Claude Fable 5 but 2.5% on Claude Fable 5.2, so each model's column needs its own figure from the Pricing page.